**Q: Need the Opus and Sonnet model IDs that support tool search, for an allowlist in our router.**

Seven Opus IDs and four Sonnet IDs are listed as supporting the tool search tool, the Claude Platform feature that loads tool definitions on demand.

Opus: `claude-opus-5-6`, `claude-opus-5-5`, `claude-opus-5`, `claude-opus-4-8`, `claude-opus-4-7`, `claude-opus-4-6` and `claude-opus-4-5-20251101`.

Sonnet: `claude-sonnet-5-6`, `claude-sonnet-5-5`, `claude-sonnet-5` and `claude-sonnet-4-6`.

Copy the oldest Opus entry carefully, because `claude-opus-4-5-20251101` carries a date suffix and the other ten do not. The earliest Sonnet ID on the list is `claude-sonnet-4-6`. Fable, Mythos and Haiku models have supported IDs too, so these eleven cover only the Opus and Sonnet part of your allowlist.